**Which Claude plan can restrict access by network address?**

An organization that wants Claude to accept its members' requests only from approved network locations needs the Enterprise plan. No other Claude plan offers this control. The feature that provides it is called IP allowlisting: the organization keeps a list of approved IP addresses, and Claude denies requests that come from anywhere else.